**How do I write a Python cost tracker for the Claude Code status line that survives empty values?**

Guard against both missing keys and nulls. Parse the session JSON that Claude Code sends on stdin with `json.load(sys.stdin)`. The `.get('cost', {})` call and the `0` default cover absent keys, while the trailing `or 0` covers a field that is present but null.

```python
#!/usr/bin/env python3
import json, sys

data = json.load(sys.stdin)
model = data['model']['display_name']
cost = data.get('cost', {}).get('total_cost_usd', 0) or 0
duration_ms = data.get('cost', {}).get('total_duration_ms', 0) or 0

duration_sec = duration_ms // 1000
mins, secs = duration_sec // 60, duration_sec % 60

print(f"[{model}] 💰 ${cost:.2f} | ⏱️ {mins}m {secs}s")
```

The f-string prints the model name, the estimated cost in dollars to two decimals, and the elapsed minutes and seconds.